# How a Kotlin MCP client hands server tools to Claude

A Model Context Protocol (MCP) server publishes tools, and a client passes them to a model. The sample Kotlin client uses `io.modelcontextprotocol:kotlin-sdk:0.16.0` for MCP and `com.anthropic:anthropic-java:2.15.0` for Claude, together with `io.ktor:ktor-client-cio:3.2.3` and `org.slf4j:slf4j-simple:2.0.17`. All four come from `mavenCentral()`, and the GitHub releases page of `modelcontextprotocol/kotlin-sdk` is the place to check for the latest versions.

Tool discovery begins only after a connection succeeds, which depends on the protocol version. The latest stable Kotlin SDK release supports MCP 2025-11-25, so the server has to accept that version. Servers restricted to 2026-07-28 are out of reach for this client.

The two SDKs represent tools with different types, so the connected client, `mcp`, lists the tools and the code converts each one:

```kotlin
private lateinit var tools: List<ToolUnion>

// inside connectToServer, after mcp.connect(transport)
val toolsResult = mcp.listTools()
tools = toolsResult.tools.map { tool ->
    ToolUnion.ofTool(
        Tool.builder()
            .name(tool.name)
            .description(tool.description ?: "")
            .inputSchema(
                Tool.InputSchema.builder()
                    .type(JsonValue.from(tool.inputSchema.type))
                    // properties and "required" are copied here too
                    .build(),
            )
            .build(),
    )
}
```

A null description turns into `""`. The finished list is attached to requests for Claude, whose settings come from three constants:

```kotlin
private const val MODEL = "claude-haiku-5-5"
private const val MAX_TOKENS = 10_000L
private const val MAX_TOOL_TURNS = 10
```

The token figure is large on purpose. Adaptive thinking is what `claude-haiku-5-5` does when not told otherwise, and thinking shares the `max_tokens` cap with the reply, so the cap must accommodate the two combined. `MAX_TOOL_TURNS` bounds how many rounds of tool execution a single query can run.